The "What was supplied, and by whom" fields of the supplier-caused flag contract in Anthropic's claude-for-manufacturing plugin identify the part and the vendor. `part_number`/`part_number_verbatim`, `supplier_id`/`supplier_id_verbatim` and `supplier_name` are required. `part_revision` is nullable but required for sourcing. Three fields are marked "Degrades" rather than required: `lot_number` (the implicated material lot), `purchase_order` (the PO the lot arrived on) and `qty_affected`. `uom`, the unit of measure, is required with `qty_affected`, and the `received_at` timestamp is optional.